Prompt caching is a cost lever on the Claude API. It reuses tokens on subsequent turns instead of reprocessing them. In the Claude Cookbook checklist "Cost Optimization on the Claude API," prompt caching is step two, placed directly after the preparation work of getting the use case running on a capable model, building an eval and measuring a baseline.